**A friend's company gets different Claude API limits from ours. What decides that, and are we stuck where we are?**

The likely reason is that the two organizations are on different usage tiers. A usage tier is the level that defines an organization's limits on the Claude API, and Start, Build and Scale are examples. Placement is automatic and rests on two things: the organization's usage history and its account standing. You aren't stuck, because an organization can move to a higher tier over time as it uses the API. If you need more than your tier's standard limits, you can also request higher limits.